Elliot recorded screencasts that taught programming with Claude Code. Lines like "Cooked for 1m 6s" appeared after turns and distracted his viewers, so he cropped them out in editing. He also wished he could approve an action and add a remark in the same step.

Claude Code 2.1.7 (January 14, 2026) added the `showTurnDuration` setting to hide turn duration messages, the lines reporting how long a turn took. Using that setting, Elliot hid them at recording time and dropped the cropping.

The same release added the ability to provide feedback when accepting permission prompts, the requests in which Claude Code asks before taking an action. When Elliot accepted a prompt to run his tests, he could include a comment for Claude along with the acceptance.